When many sessions should be graded against the same criteria, and those criteria should be reviewed the way code is, keep them in a file. For Outcomes in the Claude Managed Agents beta, the production approach is a single upload through the Files API, after which each `user.define_outcome` event points to it with `rubric: {"type": "file", "file_id": ...}`. Notebook experiments can skip the upload and pass the grading text inline as `{"type": "text", "content": ...}`.